**How Claude Tag treats what it reads during a connector task**

Claude Tag is Claude working in Slack, where it can use a member's personal connectors (tools on their own claude.ai account) for that member's tasks. During such a task, Claude is designed to treat whatever it reads as material to weigh rather than commands to follow. That covers web pages it visits, comments on GitHub pull requests, and Slack conversations it is asked to summarize. The treatment matches the one given to other people's messages in the thread, which reach Claude as information about the task.